**Two analytics APIs under one accessor?**

*Terse version: is `client.beta.organization.analytics.cost` part of the Claude Enterprise Analytics API or not?*

Not part of it. `.analytics.usage` and `.analytics.cost`, under `client.beta.organization` in Anthropic's SDKs, belong to the Usage and Cost Analytics API. That API is separate from the Claude Enterprise Analytics API, even though the two share the `.analytics` accessor.

The difference shows in who they serve. The Claude Enterprise Analytics API is one of the endpoints for Claude Enterprise organizations. The Usage and Cost Analytics API serves Claude Console organizations and Claude Enterprise organizations alike, so a Console organization can use `.analytics.usage` and `.analytics.cost` too.